**Q: Our security reviewer wants to know where Claude for M365 sends login credentials. Do they only go to the provider we sign in to?**

Mostly. Claude for M365 sends sign-in credentials to the services the sign-in is for, with two exceptions. First, a credential that you place in the query string of the manifest URL (the address Office opens to load the add-in) also reaches Anthropic's server at `pivot.claude.ai` on every load, and that server's request logs record it. Second, a Vertex AI sign-in returns Google's one-time authorization code to `pivot.claude.ai` in the query string, where request logs can record it. That code cannot be exchanged for a token without your OAuth client secret. Keep credentials, including that secret, out of the manifest URL query string.